`clear_tool_uses_20250919` and `clear_thinking_20251015` are the two strategy types for context editing in the Claude API (beta `context-management-2025-06-27`), set in `context_management.edits`. The first clears old tool results, and with the optional `clear_tool_inputs: true` it clears the `tool_use` parameters too. The second clears thinking blocks. This fragment removes both old results and their call parameters:

```json
{"context_management": {"edits": [{"type": "clear_tool_uses_20250919", "clear_tool_inputs": true}]}}
```